The release archive for self-hosted Claude Managed Agents is the download that contains the two Helm charts and the image build files for a Kubernetes install. You request access to the archive, and to self-hosted Claude Managed Agents itself, by contacting your Anthropic account team. One group can skip that request: members of a Claude Console organization that already has access sign in to the Claude Console at https://platform.claude.com and switch to that organization.